On the Claude API, Amazon Bedrock and Claude Platform on AWS, thinking titles are a Messages API beta whose model availability is listed as "All models". Titles are short status lines that stream while Claude thinks, and they work on Claude 4 and later models. The `bedrock-runtime` endpoint of Amazon Bedrock is treated separately. It has its own explicit list of supported models, so the "All models" entry for Amazon Bedrock does not describe it.